**Questions and answers on improving a close over time**

These answers describe the close-management skill in the finance plugin of Anthropic's knowledge-work-plugins GitHub repository. The skill does not give financial advice, and qualified financial professionals should review close activities.

**How is the length of a close measured?**
Close duration is the number of business days from period end to hard close, when the financial statements are finalized. The goal is to reduce it over time.

**Which metrics have a target of zero?**
Two do: late tasks, meaning tasks completed after their deadline, and restatements or corrections, meaning errors found after close.

**What else is tracked?**
Reconciliation exceptions, which are reconciling items that require investigation, should fall over time. Adjusting entries after soft close (the point at which journal entries are finalized) are those posted during management review, and they should be minimized.

**What should a team discuss after each close?**
The retrospective covers what went well and should continue, what took longer than expected and why, and which blockers came up and how to prevent them. It also asks whether any surprises in the financial results should have been caught earlier, and what can be automated or streamlined for next month.

**What must be in place to close in three days?**
The skill names six prerequisites. Recurring journal entries (depreciation, amortization and standard accruals) must be automated, and so must intercompany elimination. Reconciliation has to happen continuously during the month, and pre-close activities such as cut-off and accrual estimates have to be completed before month-end. The team must be empowered, with clear ownership and minimal handoffs, and sub-systems need real-time or near-real-time integration.